What `GetWebIdentityToken` hands back is an OIDC token bearing an AWS signature and asserting the IAM identity of whoever called it. This AWS STS API authenticates with the workload's ambient AWS credentials, meaning the ones already present in its environment. For Workload Identity Federation (WIF) to the Claude API, the result is a single integration that runs on Lambda, EC2, ECS, and EKS.